**Q: We're on an Enterprise plan and keep our internal plugins in a Git repository. Should I tell every employee to add it as a marketplace in Cowork?**

That isn't the route for organization-wide distribution. To get plugins from a Git repository to everyone in a Team or Enterprise organization, an Owner syncs the repository from organization settings.

The **Add marketplace** option on Cowork's Plugins page covers a different case: a marketplace that you add yourself by entering a repository URL. If your goal is the whole organization, ask someone with the Owner role to set up the sync in organization settings instead of having each person add the repository individually.